An operator who sets two conflicting options and finds that the program quietly changed one of them has been surprised, even if the corrected result is safer. For that reason, a fix that refuses an inconsistent configuration is favored over one that silently repairs it. This preference for rejection belongs to the Configuration Interaction Audit, the stage of the Claude Security plugin's attack-surface-analysis skill that examines dangerous combinations of runtime options.